`get_current_datetime_schema` is an example Claude API tool schema for the Python function `get_current_datetime(date_format="%Y-%m-%d %H:%M:%S")`. It gives Claude the tool's name, a description of what the tool returns, and an `input_schema` with a single string argument, `date_format`, which has a default and is not listed as required.

```python
get_current_datetime_schema = {
    "name": "get_current_datetime",
    "description": "Returns the current date and time formatted according to the specified format",
    "input_schema": {
        "type": "object",
        "properties": {
            "date_format": {
                "type": "string",
                "description": "A string specifying the format of the returned datetime. Uses Python's strftime format codes.",
                "default": "%Y-%m-%d %H:%M:%S"
            }
        },
        "required": []
    }
}
```